**Someone told me Curative has an AI agent negotiating over 2,000 contracts every week. Is that number right?**

Yes, that matches the figure on the Claude Resources page, which says Curative's deal-making agent negotiates 2,000+ provider contracts a week. The rate is weekly, and the agreements in question are provider contracts. Curative is building a national provider network with agents on Claude, and the deal-making agent is the one credited with that volume of negotiation. The story is titled "How Curative is building a national provider network with agents on Claude," and the Claude Resources page lists it under both its Startups category and its Healthcare & life sciences category.